Nationwide Medicare Part B research in Claude breaks into four needs, each with a matching tool. Clinical evidence reviews come from `search_technology_assessments`. Advisory committee discussions are found with `search_medcac_meetings`. For following coverage analyses and letters there is `search_nca_cals`, and the official policies that apply across the whole country, known as National Coverage Determinations, are located with `search_ncds`. Together these make up the national coverage tools of the CMS Coverage connector for Claude.